# Runbook: auditing pinned Claude models for deprecation

This runbook is for a team that has Claude model IDs written into its configuration and wants to know which ones need replacing. It uses the Claude API's List Models endpoint, `GET /v1/models`.

**Request every stage.** The default listing contains only `active` and `deprecated` models, so a retired model simply fails to show up. Pass the `lifecycle[]` query parameter with all three allowed values (`active`, `deprecated`, `retired`; the maximum is 3) so that retired entries are included. The filter returns models that are in any of the stages given.

**Act on each model's `lifecycle` value.**

| `lifecycle` | Meaning | Action |
|---|---|---|
| `active` | Available for use, open to new adopters, not scheduled for retirement. This is the field's default. | None. |
| `deprecated` | Still callable for organizations with existing access, closed to new adopters, headed for retirement. | Plan a migration. |
| `retired` | No longer available. Inference requests that name it fail. | Replace it now. |

A retired model keeps its place in the catalogue as the historical record of its retirement, so being listed does not make it usable.

**Record the dates.** For `deprecated` and `retired` models, `deprecated_at` gives the RFC 3339 time of the most recent deprecation. An `active` model has `null` there. Because retired models also carry this timestamp, `deprecated_at` cannot tell the two stages apart, and `lifecycle` has to. When the report shows model age, it reads `created_at`, the RFC 3339 release time. That field may contain an epoch value when the release date is unknown, so the report should not present such a value as a real launch date.